In-house counsel may need to stop between preparing a demand and writing it, whether to gather business input, consult outside counsel, or handle insurance tender. To leave room for that pause, the litigation-legal plugin in Anthropic's claude-for-legal GitHub repository deliberately splits the work across two skills. Writing the letter is the job of `demand-draft`. The earlier step, which records the context and produces no letter text, is the `demand-intake` skill.